# Questions and answers on the Claude API's beta Organization endpoints

**How is a user invited to an organization?**

The Create Invite endpoint does this by email. The request is `POST /v1/organizations/invites`, and it invites the user to join the organization.

**What is External Storage, and can its name be changed?**

External Storage is a bucket in the organization's own cloud account that has been registered through the Claude API. Update External Storage, `POST /v1/organizations/external_storage/{external_storage_id}`, renames it. The same endpoint can also clear the name altogether.

**Does the storage have to be in a particular status before it is renamed?**

No. Renaming External Storage or clearing its name is allowed in any status.

**Does activation also treat every status alike?**

It does not. `POST /v1/organizations/external_storage/{external_storage_id}/activate` verifies External Storage that is pending and makes it available, whereas storage that is already available, active or draining is returned unchanged, without any check.

**Which endpoint shows encryption keys for Claude on Google Cloud's Agent Platform?**

Get Google-Managed Project Data Controls shows them for a Google Cloud project, which is named by its project number in the path:

```
GET /v1/organizations/providers/google/projects/{project_number}/data_controls
```

**What else does that call return?**

Alongside the project's encryption keys, it gets the project's storage buckets for Claude on Google Cloud's Agent Platform, and it gives each region's status.